**Q: A background session opened a draft pull request without asking me. I thought it always asked first. Could it have pushed to main?**

The asking step went away in Claude Code v2.1.198. From that release, a background session that had isolated its work in a worktree began doing three things when it finished, instead of asking first: it committed, pushed its own isolated branch, and opened a draft pull request.

The push went to the session's own branch, never `main` or `master`. The change applied to sessions that isolated their work in a worktree. Background sessions are the conversations managed from agent view (`claude agents`), which is in research preview.